Dariela is building a Windows bot that sits in on board meetings. Her call to grab the audio handle sometimes comes back empty, and once the program misbehaved when she touched chat after everyone had left. She wants to know when these objects are actually usable.

The Windows Meeting SDK authentication-pattern guide in the Zoom plugin (a partner-built plugin in Anthropic's knowledge-work-plugins repository) ties the meeting controllers for audio, video and chat to meeting status:

| When | Controllers |
|---|---|
| Before `MEETING_STATUS_INMEETING` | Not available; getters return `nullptr` |
| After `MEETING_STATUS_INMEETING` | Safe to use |
| After `MEETING_STATUS_ENDED` | Pointers are invalid |

So `GetMeetingAudioController()`, `GetMeetingVideoController()` and `GetMeetingChatController()` belong in the window between those two statuses. A `nullptr` fits the first row, and using a pointer after the meeting ended fits the third.